# How to test an HTTP MCP server with curl when Claude Code can't connect

Use this procedure when a hosted Model Context Protocol (MCP) server won't connect in Claude Code. It is the first step when the status reads `Connection error`, because Claude Code appends no explanation to that status on any version. For a stdio server, which runs as a local process, the equivalent check is running its configured command in the terminal.

**1. Get the exact URL.** Run `claude mcp get <name>` to see the full URL you configured.

**2. Request it from your machine.** With Sentry's server as the example:

```bash
curl -I https://mcp.sentry.dev/mcp
```

PowerShell users should type `curl.exe`. Plain `curl` there is an alias for `Invoke-WebRequest`, so the request wouldn't go to the real curl binary.

**3. Interpret the response.**

| Response | Meaning | Next move |
|---|---|---|
| `404` or `405` | The server is up. Many MCP endpoints answer only POST requests. | Treat the URL as reachable. |
| `401` or `403` | The server is up and requires authentication. | Sign in through the browser, or, for token-based servers such as GitHub's, pass `--header "Authorization: Bearer <token>"` on `claude mcp add`. |
| Nothing | No response came back. | Check the URL and your network. |

**4. Check the path if Claude Code itself gets a `404`.** In that case, selecting the server in `/mcp` shows `MCP endpoint not found at <origin>. Check the URL in your MCP config.` The message gives the origin only, without the path. Compare the path from step 1 with the server's documented MCP endpoint path, run `claude mcp remove <name>`, and add the server again with the correct URL.